A graduate student in economics has three jobs this week: a regression on a small survey file, an exploration of one dataset that he wants to keep loaded while he works, and a simulation that will run for a long time. He wants Claude to write and execute the code for each, and he is unsure which machine should do the computing.

Claude Science, which is turned on inside Claude, can run code in three places. Anthropic's cloud is the default, needs nothing set up, and is best for quick analyses and small datasets, so the survey regression belongs there. His own computer is best for keeping data loaded longer, which suits the exploration. A server, lab machine, or cluster is best for large or long-running jobs, so the simulation goes to his department's cluster.